Future runs of a recurring agent should stop at $20 each, while today's session is still working. In Claude Managed Agents (beta), that live session stays on the cap it began with unless you change it through the session itself. Later runs pick up a limit set on the scheduled deployment, written like a session budget with the amount in cents. The Python SDK takes it, at creation or as in this update, through `budget`:

```python
updated_deployment = client.beta.deployments.update(
    deployment.id,
    budget={
        "type": "limit",
        "max_list_cost": {"amount": "2000", "currency": "USD"},
    },
)
print(updated_deployment.budget.max_list_cost.amount)  # 2000
```